**Effect of a missing ID under `compartment_uuid`**

`kms:EncryptionContext:anthropic:compartment_uuid` is the condition key whose list decides which Anthropic workspaces can use an AWS KMS key under a workspace-limited CMEK (customer-managed encryption key) policy. Each entry is a workspace's compartment ID.

```json
"StringEqualsIfExists": {
  "kms:EncryptionContext:anthropic:compartment_uuid": ["<COMPARTMENT_UUID>"]
}
```

If a workspace has no entry here, the key is unavailable to it. For that reason the entry gets written into the policy first, and the key is attached to the workspace afterward.